A math coach once watched a student argue, correctly, that a supposedly wrong option on a quiz was also right. He now wants a method for catching such questions ahead of time.

Gate A in Anthropic's k12-check-for-understanding skill is a test that each multiple-choice item has exactly one defensible answer. The skill tells Claude to take every choice in turn, including the distractors (the intended wrong answers), and write one line stating the strongest case that the choice is correct. The case may use only what the stem, meaning the question text, and its figure state. Claude then counts the choices whose case survives.

The lines go in the scratch file `/tmp/verify_notes.md`, not in `$OUTPUT_DIR`, because a case that has to be typed out has to be actually made. The skill calls "Wrong because it isn't the key" the gate failing silently.